An intern rebuilding a profile slide sees a slim strip of color beside every heading and wonders whether it is optional decoration. Under the fsi-strip-profile skill, in the investment-banking plugin of Anthropic's anthropics/financial-services repository, it is required. Each quadrant header on a company profile must have an accent bar to its left in the company's brand color.

In PptxGenJS the bar is a narrow rectangle, 0.08 inches wide and 0.25 inches tall, and the 14pt bold header text starts just past it at x=0.45:

```javascript
slide.addShape(pptx.shapes.RECTANGLE, {
  x: 0.3, y: 0.6, w: 0.08, h: 0.25,
  fill: { color: 'E31937' }  // Use company brand color
});
slide.addText('Company Overview', {
  x: 0.45, y: 0.6, w: 4.5, h: 0.3, fontSize: 14, bold: true, fontFace: 'Arial'
});
```

The value `E31937` is the example's color and is replaced with that of the company being profiled.